An 8X increase in the number of employees upskilled in a single year, alongside delivery and administration costs lower than the previous year's, was the outcome that one Claude customer described to Anthropic. The eightfold growth was stated as an expectation for the year of the case study. It came from Taylor Malmsheimer, COO of the AI upskilling company Section.